In the `ip-legal` plugin of `anthropics/claude-for-legal`, the `cease-desist` skill directs Claude to check the `## Matter workspaces` setting in the practice profile after loading it. If `Enabled` is `✗`, Claude skips matter handling and uses practice-level context. If workspaces are enabled but no matter is active, Claude asks which matter the letter is for and offers two answers: switch to a matter with the command below, or say `practice-level`.

```
/ip-legal:matter-workspace switch <slug>
```